**Need config: Claude Code on stable releases, never installing anything older than 2.1.323.**

Two keys in `settings.json` do it:

```json
{
  "autoUpdatesChannel": "stable",
  "minimumVersion": "2.1.323"
}
```

`autoUpdatesChannel` set to `"stable"` points background auto-updates and `claude update` at the stable channel, whose version is typically about one week old and skips releases with major regressions. `minimumVersion` makes those same updates refuse any version below 2.1.323.

Two caveats apply. This constrains updates only, so it won't block an older build from starting; that takes the managed setting `requiredMinimumVersion`. Also, Homebrew installs ignore `autoUpdatesChannel`: the `claude-code` cask is the one that tracks stable.